Stray digits and ragged line breaks litter the text that a construction-bidding platform pulls from subcontract PDFs, and the developer has been deleting them by hand before asking Claude for summaries.

Anthropic's legal summarization example prepares a PDF in two stages: extract the text, then clean it. In Python it looks like this:

```python
import re
import pypdf


def get_llm_text(pdf_file):
    reader = pypdf.PdfReader(pdf_file)
    text = "\n".join([page.extract_text() for page in reader.pages])
    text = re.sub(r"\n\s*\d+\s*\n", "\n", text)
    text = re.sub(r"\s+", " ", text)
    return text
```

`pypdf.PdfReader` opens the file, and each page's `extract_text()` result is joined with newlines. The first substitution removes page numbers, which sit alone between line breaks. The second collapses extra whitespace into single spaces. Page numbers are removed first, while the newlines that the pattern matches still exist. The returned string is ready to place in a prompt for Claude.